# Quick reference card: something is missing from a Claude thinking stream

Find the thing that didn't arrive, then read across. `display` is the setting that controls what thinking text a Claude API response returns, and `thinking_delta` is the stream event that carries that text.

| What is missing | Explanation | Action |
| --- | --- | --- |
| Text during reasoning, with `display: "summarized"` on Claude Opus 5.6 or Claude Sonnet 5.6 | These models pause without text, then send the summary in `thinking_delta` events. Progress updates and the remaining response stream as usual. | Treat the pause as normal. |
| A summary, although the response ended normally | Summaries can be absent even from such responses. | Accept an empty `thinking` field. Send the block back as usual if it has a signature. |
| `estimated_tokens`, although the `thinking-token-count-2026-05-13` beta header was sent | With `"summarized"`, only Claude Opus 5.6 and Claude Sonnet 5.6 send estimates. Other models send them with any other `display` value. | Check the model and `display` pairing. |
| Empty events, behind the LiteLLM gateway | LiteLLM's OpenAI-format routes, such as `/chat/completions`, drop them, and long thinking can then time out even in apps that show no summaries. | Apply one fix from the list below. |

**LiteLLM fixes (one is enough)**

- Give the client a longer timeout.
- Move the traffic to LiteLLM's `/v1/messages` route.
- On a LiteLLM proxy, open the configuration file and, under `litellm_settings`, give `sse_keepalive_ping_interval_seconds` the value `15`.